**Checklist, please: whole-org Claude Tag policy check, start to finish.**

With the Claude Tag API (beta, Claude Enterprise organizations only), work in this order and read every page of each paginated list:

1. List Slack Workspaces, with `include_inherited` set to `true`.
2. List Slack Channels per workspace the same way, sending `slack.workspace_id`, not the `slws_` ID.
3. List channels stored under the Grid's ID, if a Slack Enterprise Grid is connected.
4. List Bundles (named sets of access), then each Bundle's targets (its attachments).
5. Match `slch_` IDs to channels, and `slws_` IDs to workspaces and their channels.
6. Check claude.ai for access and channels that the lists omit.
7. Flag whatever your policy forbids, such as a guest policy of `allow`.